**Does a hook's stop hold when a Claude Code tool call fails or is refused?**

A failed tool call doesn't cancel a stop requested by a Claude Code `PreToolUse` or `PostToolUse` hook, and neither does a call that finishes while Claude's response is still streaming; the turn ends in both situations. The outcome differs if the permission check turns down a `PreToolUse` call, because then the stop has no effect. The stop in question is the one a hook requests by returning `continue: false` in its JSON output.